`Remove-ClaudeUserData.ps1`, the script for returned Windows devices in third-party (3P) deployments of Claude Desktop, was updated with v20.10192.0 on 2026-12-29. It then also deleted third-party data where an earlier .exe install had been removed, and data that Claude Setup had put aside. Administrators needed to get the new script and run it again on devices that had such an install.